**Q: My understanding is that I can run `/review-commerce-agent` just to get an assessment, without it converting my agent. Is that right?**

That's correct. In the commerce-builder Claude Code plugin (anthropics/commerce-agents), Steps 1 to 3 of `/review-commerce-agent` map the agent, write the decision record into the project's `CLAUDE.md`, and produce the conversion table. A review alone ends there. Step 4, which converts rows to match the reference, covers only the rows you pick.

The command's argument is where the agent's code is and what prompted the review, if you know. Its hint reads:

```
[where the agent's code is, and what prompted the review, if known]
```

If there is no agent to read, the command stops and suggests `/scaffold-commerce-agent` instead.